Whether Claude is reached through the Claude API, Microsoft Foundry, Claude Platform on AWS, Amazon Bedrock, Amazon Bedrock (bedrock-runtime), or Claude Models on Google Cloud in its Anthropic managed or Google managed form, the control over response token spending is stable there. It qualifies for zero data retention (ZDR) too, although Covered Models are subject to restrictions. That control is the effort parameter.